**Questions a security reviewer asks about Workload Identity Federation for the Claude API**

*What does the workload present as proof of identity?*
It presents a signed JWT from an identity provider (IdP) that you already operate. Most platforms supply one already, through a Kubernetes projected service-account token, the Google Cloud metadata server, the Azure Instance Metadata Service (IMDS), or the GitHub Actions OIDC endpoint. The `iss` claim names the provider, and `sub` and the other claims name the specific workload.

*What does Anthropic check?*
The Anthropic SDK posts the JWT to `POST /v1/oauth/token` with the RFC 7523 `jwt-bearer` grant. Anthropic verifies it against two things. One is the issuer's JWKS, the public keys used to verify JWT signatures. The other is the match conditions of the federation rule, the resource that binds an issuer to a service account.

*What comes back?*
A short-lived access token of the form `sk-ant-oat01-...`. It acts on behalf of the rule's target service account, a named, non-human identity in your Anthropic organization.

*Which lifetime setting will the rule have?*
That depends on how the rule was created. The Claude Console's **Connect workload** wizard prefills `token_lifetime_seconds=600` and `oauth_scope=workspace:developer`, and you can adjust both. An API request that omits `token_lifetime_seconds` gets 3,600 seconds.

*Does a short lifetime close the review?*
No. Short-lived tokens limit the harm from a leak, but federation is not a complete security solution. Its strength is capped by the upstream IdP that signs the JWT. For defense in depth, review it together with the controls that the IdP already supports: workload identity binding, conditional access, and audit logging.